**Creating an action URL for a user profile in Go**

An action URL for a user profile is created by a POST to /v1/user_profiles/{user_profile_id}/action_urls in Anthropic's API. Go code using the Anthropic Go SDK gets the outcome as an `*anthropic.BetaUserProfileActionURL`. The call lives one level below the beta user profiles service, in a group called `ActionURLs`, and is written `client.Beta.UserProfiles.ActionURLs.New`.

```go
// params: anthropic.BetaUserProfileActionURLNewParams
actionURL, err := client.Beta.UserProfiles.ActionURLs.New(ctx, userProfileID, params)
if err != nil {
	return err
}
```